doca-aes-gcm is a skill in the NVIDIA DOCA plugin on the Claude marketplace. It is meant for a user doing hands-on DOCA AES-GCM work on a BlueField DPU or a ConnectX NIC. Its description names configuring the encrypt and decrypt tasks and querying a family of functions written with a wildcard:

```
doca_aes_gcm_task_encrypt / _task_decrypt   (configuring)
doca_aes_gcm_cap_*                          (querying)
```